**Q: Our team runs its user research in Listen Labs. Is there any way to look at those studies from inside Claude, or do I have to keep switching back and forth?**

Yes, there is a plugin for this. The Claude marketplace lists a Listen Labs plugin under the tagline "Analyze user insights from Listen Labs." It lets you do four things directly from Claude: browse your Listen Labs studies, pull response data, review study designs, and surface analysis insights. That covers finding a study, checking how it was designed, reading the responses it collected, and seeing what the analysis shows. The listing page for the Listen Labs plugin has an "Add to Claude" link.